**Worked example: rereading spend limits before a Claude Enterprise seat migration**

Dana is an Owner of a Claude Enterprise organization that is about to move from Standard and Premium seats to the Claude Enterprise usage-based seat. Claude Enterprise has three cascading levels of spend limits: organization (the entire org), group controls (groups with role-based access controls, or RBAC) and individual (a specific user). The Primary Owner or an Owner sets each one. Dana reviews what is already configured.

**Organization: $10,000 on usage credits.** This figure carries over, but after migration it covers all consumption and not only usage credits. No user can exceed the org-level limit, and all accounts lose access once it is reached. Dana decides that $10,000 is too low for total consumption and raises it before the migration.

**Individuals.** In Organization settings → Usage, under Spend limits by user, Dana finds two entries:

| User | Limit | Counts on Standard/Premium | Result on a usage-based seat |
|---|---|---|---|
| Ravi | $0 | Usage credits only ("extra usage") | Blocked right after migration |
| Mei | $1 | Usage credits only ("extra usage") | Can be blocked soon after |

Both limits would stay in place and begin counting all of each person's usage, so Dana raises them to amounts that cover full usage.

**Groups.** A spend limit on the engineering group also persists and will apply to all usage, so Dana reviews it in the same sitting.

**Seat type.** Finally, Dana checks whether anyone has set a spend limit for the usage-based seat type.

Dana keeps limits at all three levels and treats the organization figure as the hard ceiling.